Priya maintains a deployment tool at a logistics company and spends most of her day inside Claude Code. She keeps a second terminal window open just to see a few controls and a running tally, and she wishes those lived in the same screen as her conversation.

A Claude Code mod fits this need. A mod is a plugin whose code can draw an interface of its own inside Claude Code: panes, a band above the prompt, buttons, and text fields. It can also alter parts of the interface that Claude Code already draws. Her mod would not be limited to display, because it can respond to button presses and typed input, and it can hold state across redraws and from one session to the next. Priya could put her controls in a pane, react when she presses them, and find her tally intact the next morning.